A payroll-software vendor plans to move its help assistant from the Claude API to Google Cloud, with Microsoft Foundry as a later option. The architect lists every preview-stage dependency and asks whether automatic backup-model retries are final on any of these platforms.

They are in beta everywhere. The client-side refusal fallback middleware, the SDK component that retries responses with `stop_reason: "refusal"` on other models, has beta status on each of its seven platforms:

- Claude API
- Claude Platform on AWS
- Amazon Bedrock
- Amazon Bedrock (bedrock-runtime)
- Claude Models on Google Cloud (Anthropic managed)
- Claude Models on Google Cloud (Google managed)
- Microsoft Foundry

One language exception affects the plan. The PHP clients for Microsoft Foundry and Amazon Bedrock (`bedrock-mantle`) have no beta namespace, which the middleware needs, so retries there are written by hand.